An analyst at an insurance broker built his own add-on and passed it around the office. His manager, Adaeze, keeps hearing it mentioned and wants to know how far it has spread and who received it last.

Since the analyst owns it, this is a member-owned Plugin, and the organization Plugins API endpoint List Plugin Shares answers her question:

```
GET /v1/organizations/plugins/{plugin_id}/shares
```

A share is a grant given by the Plugin's owner. It can go to three kinds of recipient: every member of the organization, an RBAC Group, or one member. The endpoint lists the shares that the owner has given, most recently granted first, so the first entry is the analyst's latest grant. Adaeze needs only the Plugin's ID for `{plugin_id}`.